For anyone deciding where to begin among a set of Zoom skills and references, the intended way in is through a workflow skill, with the folders devoted to individual Zoom products serving as supporting reference material. This arrangement, with both kinds of content stored under `skills/`, is how the Zoom Plugin in anthropics/knowledge-work-plugins is organized.